Customers of a farm-supply advice chat are served from more than one cloud. The Go team has a declined Claude Fable 5.2 request handed to a second model on its Claude API deployment, and now wants the same result on a deployment hosted on a different platform.

The server-side `Fallbacks` parameter is documented only for the Claude API and Claude Models on Google Cloud (Anthropic managed). Elsewhere, refusal fallbacks in the Claude Go SDK come from client-side middleware in `lib/betafallback`, registered on the client (the `...` stands for its arguments):

```go
client := anthropic.NewClient(
    option.WithMiddleware(betafallback.BetaRefusalFallbackMiddleware(...)),
)
```

State is kept per conversation, so each customer chat gets its own:

```go
betafallback.WithBetaFallbackState(&betafallback.BetaFallbackState{})
```

Order matters with a `bedrock.With...` or `vertex.With...` option. The middleware must be passed to `anthropic.NewClient` before that option; after it, or on a single call, the middleware silently does nothing.